The terminal and VS Code are the two environments Anthropic named for Claude Code plugins when it announced the public beta on October 9, 2025, and plugins work across both. A plugin is a packaged set of customizations such as slash commands or hooks. Installation happens from inside Claude Code itself, where the user runs the `/plugin` command.